Priya manages a support operations group and wants to see what her new morning-brief agent would say before it says anything in front of her colleagues. She set it up from the daily-brief quickstart for Claude Managed Agents, which normally posts one short brief to a Slack channel.

A dry run gives her that preview. The agent keeps its own records, including a bookmark for each source marking where it last read, in a memory store called `state`. In `agents/daily-brief/deployment.md`, she sets that store's access and then applies the change with `ant apply`:

```yaml
access: read_only
```

With `state` read-only, the agent posts nothing, prints the brief in its final message, and cannot move a bookmark. Priya can start a run with `scripts/run.sh`, which prints the agent's last message, and read the brief there.